**What do I switch on so people can bring their chats over, and can we do our SSO change the same week?**

For a move from Claude Enterprise to Claude Desktop on 3P (Claude Desktop on a third-party provider), turn on member data export and the import wizard. Pick any optional import settings you want, such as the import prompt, the organization allowlist, and rollout by group. Confirm that devices can reach the hosts that sign-in import needs.

Hold the identity work. Changes to the claude.ai SSO connection and SCIM directory should wait until the last import is done. If they can't wait, schedule the switch between waves of users.